Changing who may message a Claude Code session through a Telegram bot normally needs no restart. The reason is that the server of the Telegram plugin for Claude Code loads its access state again each time a message arrives. Commands of the `/telegram:access` skill write their edits to that same state, all of which lives in one file: `~/.claude/channels/telegram/access.json`.